A sports news startup expects a traffic spike during a tournament. Its assistant, built on the Claude API, looks up scores online, and a load test produced some results with the error code `too_many_requests`. The developer has been raising the load by trial and error to discover the ceiling.

That error code from the web search tool means a rate limit was exceeded, and the number does not need to be guessed. An organization's web search rate limit is shown on the Rate limits page in the Claude Console:

https://platform.claude.com/spending/rate-limits

The developer can compare the figure there with the expected tournament traffic. When more room is needed, a higher limit is requested by contacting sales from that same page. The page is also useful for bulk jobs, since the Message Batches API throttles web search requests for each organization.